**Versatility test**

The versatility test checks how well Claude or another AI assistant adapts to different audiences. Pick a topic you know well and ask for three explanations of it in a single response: one for a customer who knows nothing about your service, one for a potential business partner, and one for a new employee you are onboarding. Then judge whether the shifts in audience actually landed or only the vocabulary changed, and note which version was strongest.